An organization's legal name, billing address, currency, invoice emails, payment terms, purchase order and tax IDs are all billing details, and a change to any of them appears under one activity type in the Claude API's feed at GET `/v1/compliance/activities`. To tell them apart, read the value that labels the detail: `legal_name`, `billing_address`, `currency`, `invoice_emails`, `payment_terms`, `purchase_order` or `tax_ids`, with `unspecified` also possible. That label is the `field` property of the `billing_detail_updated` activity.